**Worked Example: Two Households, One With a Plan and One Without**

Suppose an advisor runs `/pre-meeting`, the review-prep skill in Anthropic's Claude for Financial Advisors plugin, for two households in turn, with MoneyGuide connected as the planning platform.

*Household A has a plan.* The skill directs Claude to pull the full set: net worth as total, assets and liabilities; the probability of success; each goal with its name, initial expense and start year; and the plan's last-updated date. That date shows when the plan was last updated and says nothing about what changed. MoneyGuide's output is prose and is already rounded, so each figure goes into the prep document exactly as returned. Claude is told never to recompute, re-derive or re-round a figure, and if something is missing it must not fill the gap with a number of its own.

*Household B has no plan on file.* The skill treats this as a normal, informative answer from a working connector and does not regard it as a degraded read. Net worth still comes back and still goes in the document, quoted as MoneyGuide gave it. Probability of success and goals, which are pulled only when a plan exists, are marked not applicable for this household and are not left blank.

Three other treatments of Household B's absent probability of success are ruled out:

- It is never rendered as zero.
- It is never dropped silently.
- It is never marked pending, because that label would send the advisor chasing a connector problem when the connector has in fact answered honestly.